**I've got Claude Code background sessions going in several repos, and the list is getting crowded. Can I see just one project's sessions? And is there a plain-output version?**

Both are possible. Running `claude agents` opens agent view, the research preview screen for your background sessions. Adding `--cwd <path>` opens it scoped to sessions that were started under that path. For machine-readable output, `--json` prints sessions as a JSON array and exits:

```bash
claude agents
claude agents --cwd <path>
claude agents --json
```

Use the `--cwd` form to focus on a single project, and the `--json` form when a script needs to read the session list.